Fetching every row of a member spend-limit report with the Anthropic Terraform provider (public beta) needs no cap: leaving the cap out, or setting it to 0, returns all items. A different number becomes the most items that will be fetched. That cap is the Number argument `max_items` on the `anthropic_beta_effective_spend_limits` data source. It sits beside two lists of strings, `period` and `user_ids`, and all three arguments are optional.

```hcl
data "anthropic_beta_effective_spend_limits" "everything" {
  max_items = 0
}
```